**Questions and answers: Yoav Orlev of Base44 on Claude Fable 5**

Yoav Orlev, Head of Product at the vibe-coding platform Base44, gave his views in a customer story that Anthropic published in July 2026.

*What did Orlev say set Claude Fable 5 apart?*
Of the models his team had tested, he said, it was the first able to reason as if it understood how software is built.

*What did he compare it to?*
A senior engineer. His distinction was that a junior engineer has to be given every step and checked constantly, whereas a senior one only has to be briefed on the goal and the why.

*Was there a concrete example of that reasoning?*
Yes. Claude Fable 5 got stuck while changing the harness behind Base44's in-app agent. It concluded that the problem had likely been solved in another part of the codebase, went to look, and came back with the fix. Orlev said: "This reasoning of 'this probably has been solved somewhere else, so I should go there to investigate' is something we haven't seen so often in other models."

*How did trust in Claude Fable 5 affect the wider team?*
Orlev started urging product managers and designers to work in areas of the platform they had avoided out of fear of breaking things. "Fable has given us the confidence to make bolder moves with the business," he said.

*Where did Base44 want to take the product?*
As of July 2026, its aim was to go beyond building apps and also help people manage and grow what they had built. Base44 Superagents, which were public by that time, run workflows around those apps.